An educator wants readers of his entry in anthropics/claude-code-playground to see the whole working session behind it, so he plans to link the session log. It is long, and he has skimmed only the beginning and the end.

Skimming does not satisfy the repository's pre-flight checklist, `_template/PREFLIGHT.md`. If a transcript is published, it must have been read end to end and checked against the checklist's earlier items. Those include the bans on secrets and credentials, internal links and codenames, customer data and internal metrics, and any use or mention of unreleased models or features.

He reads every line and finds an internal URL halfway through, which he removes. The requirement applies only when a transcript is published. The README template, `_template/README.md`, says to link the transcript if it can be shared and otherwise to say why not.